A completed tool use cycle on the Claude API leaves behind a thinking block that no longer has to stay in context once a new `user` turn starts. On models that strip previous thinking blocks (Opus before Claude Opus 4.5, Sonnet before Claude Sonnet 4.6, Haiku through Claude Haiku 4.5), the API drops the block automatically when it is passed back. On models that keep them, such as Claude Opus 4.5 and later Opus models or Claude Haiku 5.5, the block remains unless thinking block clearing removes it.